## Reference: three ways a self-hosted memory session can end

What happens to memory files when a self-hosted Claude Managed Agents session stops depends on how `EnvironmentWorker`, the SDK worker that syncs stores under `/mnt/memory/`, exits. The table covers the Python, TypeScript and Go SDKs, the only ones that mount stores. Self-hosted memory stores are not available on Claude Platform on AWS or Claude Models on Google Cloud (Anthropic managed).

| Ending | Final sync | Changed files | Store directories |
|---|---|---|---|
| Session finishes normally | Runs | Pending uploads are flushed for up to 30 s | Removed |
| Worker cancelled mid-session | Skipped | Still uploaded | Removed |
| Worker killed | None | Unsynced edits are lost | Left behind |

The third row requires manual repair: remove the leftover directory before the next session that attaches the same store.

**Turning a stop request into the second row.** The worker ships without signal handlers, so the application has to connect SIGTERM and SIGINT to its language's cancellation mechanism.

- Python: cancel the task that is running `run()` or `handle_item()`.
- TypeScript: abort the `signal` given to the worker.
- Go: cancel the context, for example one from `signal.NotifyContext(ctx, os.Interrupt, syscall.SIGTERM)`.

In Python, inside the async entrypoint, the wiring looks like this:

```python
task = asyncio.create_task(EnvironmentWorker(client, workdir="/workspace").handle_item())
loop = asyncio.get_running_loop()
for signum in (signal.SIGINT, signal.SIGTERM):
    loop.add_signal_handler(signum, task.cancel)
with contextlib.suppress(asyncio.CancelledError):
    await task
```

A per-session container entrypoint needs this wiring so that stopping the container still uploads memory changes. On the operator's side, send SIGTERM first and leave a minimum of 30 s before escalating to a hard kill.